# The early releases of the Anthropic SDK for Rust

The Anthropic SDK for Rust, the library that Rust programs use to call Anthropic's API, reached the public as a beta. Version 0.1.0, dated 2026-12-16, was that first public beta release. Four more versions followed within a week: 0.2.0 on the same day, 0.3.0 on 2026-12-18, 0.4.0 on 2026-12-21 and 0.5.0 on 2026-12-22. With releases this close together, the version number in a project's dependency list decides which model names, fields and enum values the Rust types know about.

Two releases illustrate the point. Version 0.2.0 (2026-12-16) widened what the SDK could describe about callers and usage. For Amazon Bedrock it added two caller types, IAM user and root user. In the analytics users report it added a count of tagged requests for each user, and in organization plugin analytics it added plugin IDs.

Version 0.4.0 (2026-12-21) brought new models and new response information. It added the models `claude-opus-5-6` and `claude-sonnet-5-6`. It also added `schema_enforcement_failed` as a stop reason, a stop reason being the value that reports why a response ended, and it added thinking titles as a beta feature.

A team that wants `claude-opus-5-6` or `claude-sonnet-5-6` therefore looks to 0.4.0 as the release that introduced them, while a team that reads plugin IDs from organization plugin analytics or distinguishes IAM users from root users on Amazon Bedrock looks to 0.2.0.